Tax-season-style crunch hits a catering company every December, and its developer has a new prompt screener that has only seen test data. Management forbids any launch that could stop a planner mid-booking, and he doubts the screener can handle full volume.

Inference hooks, the Claude Enterprise feature that gets allow or deny verdicts from an organization's AI security server, offer a control for each worry. Shadow mode observes the server's verdicts on live traffic and does not act on them, so he sees how the rules behave while nobody is blocked on day one. A rollout percentage restricts inspection to a chosen fraction of requests, which keeps the load on the new server where he wants it.

Configuring Inference hooks requires the `organization:manage` permission, held by Owners and the Primary owner role only.